An IT help desk agent that works through long ticket queues needs its outdated diagnostic outputs dropped automatically. Its developer has found the Claude API feature for this and is unsure where in the SDK the settings go.

The feature is context editing, which removes stale tool results and thinking blocks from a transcript. It is in beta, and setup has three parts:

1. Make the call through `client.beta.messages.*`.
2. Use the beta `context-management-2025-06-27`.
3. Configure it in `context_management.edits` with a strategy type.

For diagnostic outputs, the strategy type is `clear_tool_uses_20250919`; `clear_thinking_20251015` clears thinking blocks instead. On Claude Opus 5.6 and Claude Sonnet 5.6, the model gets no warning before tool results are cleared. The developer should test that it saves what it needs to memory in time, or list the tool in `exclude_tools`.